Camille maintains an online shop's backend. She would like new crashes to arrive as proposed fixes, while her own code decides where they land.

The `sentry-autofix/` quickstart for Claude Managed Agents, in Anthropic's claude-quickstarts repository, turns a new Sentry issue into a pull request. A signed Sentry webhook starts one session per issue. The agent reads the stack trace and Seer's root cause analysis through the Sentry MCP (Model Context Protocol) server, using an `mcp_oauth` vault credential. It reproduces the bug with a failing test in the mounted repository and pushes a branch.

The host then opens the pull request through a custom tool, so the repository, the base branch, and the issue link (such as `Fixes SHOP-1A`) are never the agent's to choose. Once the pull request is open, the host takes away the session's push access.